**Q: I'm a clinic student withdrawing halfway through the term. I assumed only the professor can run the handoff tool in the Claude legal-clinic plugin, so do I just wait for her?**

That assumption is mistaken. The `/semester-handoff` skill in Anthropic's legal-clinic plugin (Claude for Law School Clinics) names two audiences: the professor and departing students. The professor runs it to orchestrate offboarding of the full cohort, meaning the whole group of students leaving the clinic. Individual students can run it on their own cases when they are transitioning mid-semester, and graduation and withdrawal are the two examples the skill gives. Your professor stays involved, because the resulting memos are routed according to the supervision model she set for the clinic.